A scholarship finder uses one agent to talk with students and a helper to read eligibility pages. During a session, the developer adds a new foundation's site by updating the idle session's tools. The main agent can now open it, but the helper cannot.

This is how a multiagent session behaves on Claude Managed Agents (beta, header `managed-agents-2026-04-01`). Every thread applies the updated domain lists from its next turn. The update does not alter the lists that belong to an agent listed in the `predefined_agents` list of `subagents`. Those remain as that agent's definition set them when the session was created.

The helper has its own `allowed_domains`, which lacks the new site, and a host must be covered by every applicable list. Removing a site works differently: dropping it from the session agent's `allowed_domains` cuts the helper off too, starting with the helper's next turn.